# How to start Claude apps gateway and read its protocol reference

Claude apps gateway is a self-hosted server that Claude Code and Claude Desktop reach over HTTPS with bearer tokens. These steps start it and retrieve the description of its endpoints.

## 1. Prepare what the gateway talks to

From inside your infrastructure, the gateway uses your identity provider (IdP) to sign users in, PostgreSQL to store auth state, and an upstream model provider to serve inference. Telemetry is relayed to your OpenTelemetry Protocol (OTLP) collector. Deploy on your private network, behind an internal load balancer or VPN, because `/login` refuses a gateway on a public address.

## 2. Run the server

The gateway is part of the `claude` binary, the same executable that developers use for Claude Code. The server and each developer's machine need v2.1.195 or later. Point the binary at your YAML configuration:

```bash
claude gateway --config gateway.yaml
```

## 3. Fetch the protocol reference

Any deployed gateway answers `GET /protocol` with its own reference. Replace the example hostname with yours:

```bash
curl https://claude-gateway.internal.example.com/protocol
```

## 4. Read what it covers

The reference describes the endpoints that the gateway exposes to Claude Code clients:

- SSO sign-in
- inference
- managed settings delivery
- model discovery
- telemetry

## 5. Plan for change

Breaking changes to the protocol are announced ahead of time. Backwards compatibility is not guaranteed indefinitely, so do not assume that something built against today's reference will keep working forever.